Fatima, new to Claude Code, is working in a session isolated in a worktree. The conversation shows a terse `Error editing file` line with no reason given, and she can't tell what went wrong.

When the worktree-isolation guard blocks a file edit because it can't safely resolve the path, that short line is all the conversation view displays. The guard exists to stop writes and commands from reaching the shared checkout. To read its full explanation, Fatima presses `Ctrl+O` to open the transcript view, where the complete message names the refused path forms and says how to retry.

Commands surface the block differently. A command stopped because of its working directory prints the message in its own command output, finishing with `re-run the command from its direct symlink-free path`. In both cases Claude gets the full message and usually retries without her help.